A food bank's planning tool draws on donation totals in a spreadsheet export, delivery rules in a configuration file and a coordinator's written notes. The developer maintains a script that flattens all three into one long block of text for the agent.

With Claude Managed Agents (beta), each file can keep its own format. Supported types include data files (`.csv`, `.json`, `.xml`, `.yaml`) and documents (`.txt`, `.md`). The developer uploads each one through the Files API on the Claude API and lists them in the session's `resources` array, shown here in the Python SDK:

```python
resources = [
    {"type": "file", "file_id": "file_abc123", "mount_path": "/donations.csv"},
    {"type": "file", "file_id": "file_def456", "mount_path": "/delivery.yaml"},
    {"type": "file", "file_id": "file_ghi789", "mount_path": "/notes.md"},
]
```

The agent finds all three under `/mnt/session/uploads/` in its sandbox. These extensions are examples, since the agent can work with any file type.